# How to set up Claude Science on a Pro, Max, or Ultra plan

Claude Science adds research plugins and interactive viewers to Claude chats. On these three plans you install the plugins yourself, and you need a computer to do it.

1. **Open setup.** Go to claude.ai/science and turn on Claude Science. You can also begin in a chat: Claude may offer to set it up when your question suits it or when you ask for it. If you answered such an offer with **Not now**, use claude.ai/science.
2. **Pick your plugins.** Add **Claude Science: Research and analysis**, and add **Claude Science: Life sciences** alongside it if your field calls for it.
3. **Check three settings.**
   - **Create and edit files** gives Claude the ability to run code. Some accounts label it **Code execution and file creation**. Without it, Claude Science can run neither analyses nor skills in chats.
   - **Allow plugin-listed web requests** lets Claude look things up on the websites that the plugins list. The plugins are limited when it is missing.
   - **Use the internet while making files** lets Claude install packages, and Claude also depends on it to reach those plugin-listed websites.
4. **Ask a research question.** A website or database may not be reachable immediately after setup. In that case, wait a few minutes and then start a new chat.

Whenever you want to add more plugins or manage the ones you have, return to claude.ai/science on a computer.